Being signed and being checked are separate matters for a Claude Enterprise MCP tunnel release. Anthropic's release workflow handles the first, signing the Helm chart along with the `tunnel-client` image and the `tunnel-gateway` (proxy) image. The second doesn't happen in Docker, Helm or Argo CD, since none of the three looks at those signatures. Each install or upgrade therefore has to be preceded by your own signature verification.